**Structured outputs is marked "qualified" for ZDR. Qualified how?**

*Just curious what the label means in practice.*

It means the feature is eligible for ZDR (zero data retention) with conditions attached. When you use structured outputs on Claude Platform, neither your prompts nor Claude's outputs are stored. The JSON schema is the single exception: it is cached for up to 24 hours, measured from the last time it was used. Strict tool use, which you turn on by setting `strict: true` on a tool, runs through the same grammar pipeline, so its schemas are handled the same way. One more condition belongs to the label: restrictions apply to Covered Models.